A data analyst at a health plan wants to pull finished authorization outcomes into a weekly report. She needs to know where each final result is saved and how the record is organized.

The Decision & Notification subskill of the Prior Authorization Review Skill, in Anthropic's anthropics/healthcare repository, writes the final decision record to `waypoints/decision.json`. At the top level it holds `request_id`, `decision_date` as an ISO datetime, and four objects: `decision`, `rationale`, `audit` and `notification`. Two of them look like this:

```json
  "rationale": {
    "summary": "...",
    "supporting_facts": ["...", "..."],
    "policy_basis": "..."
  },
```

```json
  "notification": {
    "letter_file": "outputs/notification_letter.txt",
    "sent_date": "..."
  }
```

For her report, `rationale` explains why the decision was made and which policy supports it, while `notification` points to the provider letter and its sent date. The `decision` object carries the outcome, and `audit` carries review details.